`Remote Control not started here` is a notice in Claude Code. It appears when you resume a conversation in a second terminal while the first terminal still has Remote Control on for it. Remote Control is the connection that lets claude.ai/code or the Claude mobile app work with a local session. To shift that connection to the terminal showing the notice, run this command there:

```
/remote-control
```